The Activity Feed, available to Claude Enterprise organizations that have the Compliance API, shows member sign-outs made through the Admin API's beta sign-out-everywhere request. Its entry includes counts of the trusted devices and sessions that the request ended. The feed also captures requests that stop partway, marking them with `completed` set to `false`. Such partial requests are absent from the audit log.